Explicit `cache_control` breakpoints are the right choice over automatic caching for a Claude prompt whose static prefix is followed by a block that changes on every request. Automatic caching, a top-level `cache_control` field, targets the last cacheable block, which in this layout is the changing one. Marking the last unchanging block instead lets every subsequent Messages API request read the cached prefix:

```json
{
  "model": "claude-opus-5-6",
  "max_tokens": 1024,
  "system": [
    {
      "type": "text",
      "text": "Static context...",
      "cache_control": { "type": "ephemeral" }
    }
  ],
  "messages": [{ "role": "user", "content": "09:41 - Summarize today's queue." }]
}
```